The chief technology officer of a mid-sized insurer is preparing a board slide and needs one concrete example of how much time AI coding agents can save on a real project, with a clear attribution.

Anthropic's article on the key benefits of agentic coding offers one. Augment Code, a company that uses Claude on Google Cloud's Vertex AI, documented an enterprise customer that completed a project in two weeks. That customer's CTO had estimated the same project would require four to eight months with traditional development. On the slide, the figure should be labeled accurately: it describes one enterprise customer, it was documented by Augment Code, and the four-to-eight-month baseline is the customer CTO's estimate of traditional development time.